An empty `allowedWorkspaceFolders` list, written `[]` in the managed configuration of Claude Desktop on third-party (3P), means that users may attach no folders and that Code sessions don't start. The agent can still create files in its own sandbox scratch space. It can also work with the files that Claude Desktop keeps for the user, such as skills, live artifacts and memory notes. The rest of the user's filesystem is closed to the agent for reading and writing, except through programs that run as the user, such as local MCP servers, plugin hooks and mods.